**Q: How do I turn on Sketch's MCP server for Claude?**

Starting the Sketch MCP server, the local connection that lets Claude work with designs in the Sketch Mac app, takes three steps:

1. Make sure Sketch is running.
2. Open a document.
3. Press **S** to open the command bar, type "MCP", and select "Start MCP Server".

These are the getting-started instructions in the Sketch listing on the Claude marketplace. All three steps happen inside Sketch, because the server is built in to the Mac app and runs locally on your device with any open document. The key to remember is **S** for the command bar, and the command to pick is named exactly "Start MCP Server".